Strict tool use, enabled with `strict: true` on tool definitions in the Claude API, can be combined with `tool_choice` type `any` for a double guarantee: Claude makes a tool call, and the inputs of that call match the tool's schema. The `any` type is a form of forced tool use in which Claude chooses the tool, so the combination is limited to models that accept forcing, such as Claude Opus 5. On Claude Opus 5.6 and 5.5, Sonnet 5.6 and 5.5, Fable 5.2 and 5.1, and Mythos 5.2 and 5.1, `any` returns a 400 error.